**Decision guide: handling awkward state Medicaid sites during the policy crawl**

The file `state-policy/CRAWL.md`, part of the fraud-detection skill in Anthropic's anthropics/healthcare repository, tells Claude how to collect policy-PDF links from state Medicaid websites and record them in a `<state>.json` config. State sites vary, and the instructions assign a response to each kind of obstacle.

**Does curl get a 403 error?** This happens often on state sites, which is why pages are read in Chrome through `mcp__claude-in-chrome__navigate` and `get_page_text`. Record the outcome in the config by setting `fetchVia` to `"browser"` when curl is refused with a 403 and to `"curl"` in all other cases.

**Is the index a hub of per-specialty sub-pages?** Follow only 2–3 of them, chosen for relevance to the skill's detectors, and capture their PDF links. The relevant areas are Transportation/NEMT, Personal Care/HCBS, Physician, Pharmacy and DME. Exhaustive crawling is not wanted, and about 10–20 documents per state is the target.

**Is a document visible but its PDF link buried?** Leave that document's `url` as `null` to show it needs a deeper click. When the real PDF href has been found, write it in.

**Do the manuals require login or registration?** Do not attempt the state. Note "login-gated" and continue.

**Is the site a maze?** The cap is 5 minutes per state. Capture the index URL and a note, then leave.

**Is a PDF right there to download?** Leave it alone. Fetching the files is the job of the script `fetch-reference.js`, once the configs exist.